**Q: Our usage logs contain `claude-opus-5`, `claude-opus-5-5` and `claude-opus-5-6`. Can I group them as one model in my dashboard, or are they separate?**

Keep them as three rows. The Claude Opus 5 line has three distinct model IDs, one per version:

- Claude Opus 5: `claude-opus-5`
- Claude Opus 5.5: `claude-opus-5-5`
- Claude Opus 5.6: `claude-opus-5-6`

The shortest string isn't an umbrella label for the other two. It identifies Opus 5 itself, and a request for "opus 5" resolves to it. Be careful with prefix matching in your dashboard query, because `claude-opus-5` is a prefix of both longer IDs and would swallow them. Compare the full string. When somebody says only "opus" with no number, they mean `claude-opus-5-6`.